"Quickstart agent" is the name of the agent you build when getting started with self-hosted Claude Managed Agents. It is defined in a Markdown file saved as `quickstart-agent.md`:

```markdown
---
name: Quickstart agent
model: claude-opus-5-6
tools:
  - type: agent_toolset_20260401
---

You are a helpful assistant.
```

The frontmatter selects the model `claude-opus-5-6` and lists one tool entry. An agent created from this file has the built-in tools and runs them without asking you first.